**Are there ready-made recipes for Claude Code Action, or do I design every automation myself?**

The Solutions Guide in the anthropics/claude-code-action repository offers ready-to-use automation patterns. Five concern reviews: automatic pull request code review, path-specific reviews triggered on critical file changes, external contributor reviews with special handling for new contributors, custom review checklists that enforce team standards, and OWASP-aligned security-focused reviews. The other four are scheduled maintenance (automated repository health checks), issue triage and labeling, documentation sync that keeps docs updated with code changes, and DIY progress tracking, which creates tracking comments in automation mode. Each Claude Code Action solution includes complete working examples, configuration details and expected outcomes.